**Last month before an MCP release: can the spec still change?**

Only for emergencies. Under SEP-3398, accepted on 2026-10-14, the Model Context Protocol release cycle has a hard freeze 1 month before release, and from that milestone specification changes are restricted to emergencies. It is separate from the earlier soft freeze at 2.5 months, which closes review and fixes the release scope. On release day three things are published: the specification itself, the release notes, and readiness guidance. One month is the planning target for the hard freeze, and the exact date comes from the published release calendar.